**Why the preview page didn't refresh**

A marketer has a sign-up page open from her Cowork project's **Files**. She typed test text into the form, asked Claude for a new headline, and still sees the old one.

This is expected where an organization deploys Claude Desktop with its own model provider and has turned on the project coordinator. A web page opened from **Files** or from Claude's message normally shows the new version by itself. After a click in the page, it stays as it is, and the file may be marked **Out of date**. Once Claude is done or waits for an answer, the new version shows after she clicks or types in the message box. Because she typed in the page, the old version stays instead, with her text.

**Reload** shows the new version at any time, but what she did in the page is then lost.